# Shared Company Profile Versus Plugin-Specific Questions in claude-for-legal

The legal plugins in Anthropic's repository anthropics/claude-for-legal split setup information in two. Facts about the company go into one shared file, while questions about how a given practice works stay with each plugin.

| Shared company profile | Kept per plugin |
|---|---|
| Practice setting, company name, industry | Playbook positions |
| What the company sells, size | Review framework |
| Jurisdictions, regulators | House style |
| Risk appetite, escalation names | Supervision model, and similar questions |

The shared file lives at `~/.claude/plugins/config/claude-for-legal/company-profile.md`, and the `product-legal` plugin's `cold-start-interview` skill handles it in two ways.

**When the file is present**, Claude is to read it and show a one-line confirmation of name, practice setting, company, industry and jurisdictions. The user can say 'update' to change it. Once the user confirms, the company questions are skipped and the plugin-specific ones begin.

**When the file is absent**, Claude is to ask the company questions and save the answers following `references/company-profile-template.md` in the plugin root. It then tells the user: "I've saved your company profile — the other legal plugins will read it and skip these questions."

The `product-legal` interview goes on to study the company's own launch reviews. Its stated reasoning is that product counsel depends on the company more than other legal practices do: a fintech's launch blocker is an ad-tech company's FYI, and a consent decree makes a feature high-risk that would be routine at a company unknown to the FTC.